A developer of a podcast-editing service pasted a long house style guide straight into the Terraform configuration so that an agent could follow it. Now the entire guide sits in Terraform's saved records, and she would rather it didn't.

The Anthropic Terraform provider (beta) publishes a folder of files as a skill through `anthropic_skill`. Every `file` block sets `path` plus exactly one of `content`, which is inline text, or `source`, which is the path of a file on disk. The choice decides what goes into Terraform state. A file written as `content` is stored there in full, while a file given as `source` leaves only its hash.

She moves the guide to disk and writes the block this way inside the resource:

```hcl
file {
  path   = "my-skill/style-guide.md"
  source = "skills/my-skill/style-guide.md"
}
```

Binary files also work with `source`.